**My error handler treats every 404 as "we lack access to this model." Any trap with Claude Mythos 5.1?**

Yes. On the Claude API, a 404 `not_found_error` from Claude Mythos 5, 5.1 or 5.2 has two possible meanings. One is the case you handle: you don't have access to the model. The other is that your data retention configuration doesn't meet the model's requirement.

Mythos models are Covered Models, which require 30-day retention unless your organization qualifies for zero data retention with them. The other Covered Models (Claude Fable 5, 5.1, 5.2 and Claude Opus 5.6) report an unmet requirement as a 400 `invalid_request_error`, but Mythos uses the 404.

Because the status is ambiguous, ask your account team to confirm your access before you turn on retention.